The Vault administrators at a container-port scheduling firm allow a sign-in method that is neither AppRole nor Kubernetes. A developer there wants a self-hosted Claude Managed Agents server to keep its agents' credentials in that HashiCorp Vault, and considered pasting tokens in by hand.

The server's `secret_store` block takes exactly one of three login methods. `approle` suits Docker Compose, a host, or the server Helm chart. `kubernetes` is only for a Kubernetes install of your own whose server pod has a service account token. `token_file` covers any other Vault login method, which is this firm's case. Run Vault Agent beside the server and have it write its token to the named file:

```yaml
secret_store:
  type: hashicorp_vault
  address: https://vault.internal:8200
  prefix: cma-server/prod/
  token_file: /run/vault/token
```

With `token_file` set, leave `approle` and `kubernetes` out of the block.